From $1.13 USD down to $0.44 USD per task: that was the change in average cost Anthropic measured on September 24, 2026, for one Claude Opus 5.5 agent at `medium` effort, the model's default. On the typical task, cost fell 60% and time 47%, while the 0-to-100 rubric score came out 4.1 points lower (95% interval 2.9 to 5.2). The benchmark was DRACO, 100 research tasks spanning 10 domains. The cause was a pair of prompt changes on the Claude API: a time-matters sentence and an elapsed-time clock.